"One click does one thing" is a requirement for the page of the sample shop in Anthropic's claude-cookbooks repository: clicking again while the first click is in flight has no effect. If an action is refused, the page gives the reason and keeps the same person, order and page of orders. Typed amounts are either read to the cent or rejected before sending, and each control needs a label for a screen reader to read out. tinyshop's `RULES.md` lists these under "The web page".